Raj, a freelance researcher, entered a server address in Claude and was suddenly sent to another company's sign-in page. A colleague who connected a different service saw a form inside Claude instead. Raj wonders whether something broke.

Both experiences are normal when adding a Custom Connector for a remote MCP (Model Context Protocol) server, which is an internet-hosted provider of tools and data. Most such servers require authentication to secure their resources, and the method depends on the server's implementation. OAuth, API keys and username/password combinations are the common ones. The prompts may redirect to a third-party authentication provider or display a form within Claude. Raj should connect only to servers from trusted sources and review the permissions requested. Once he completes the prompts, Claude establishes a secure connection to the server.